The `material-contract-schedule` skill in anthropics/claude-for-legal carries a privilege warning about two working documents. One is the consent overlay, the internal table of scheduled contracts that require consent. The other is any working draft of the material contracts schedule that exists before delivery. According to the skill, both are derived from privileged diligence materials and inherit their privilege and confidentiality status. It warns that "distribution beyond the privilege circle can waive privilege."